**Two questions after a rejected workspace setting**

Which workspace did you try to change, and was the Compliance API on at the time? Those answers explain many refusals when a platform sets up Enterprise Frontier Safeguards (EFS) for its customers on Claude Platform. Anthropic won't enable EFS or disable Anthropic Human Review on the Default Workspace, so pick a different one. It refuses the same two changes while the Compliance API is off, so switch that API on and try again.